**Q: The single-agent-loop-kit support-desk run was scored on whether requests went to the right subagent, wasn't it?**

It wasn't. The main metric agreed on 2026-10-08 for that example run in anthropics/single-agent-loop-kit was golden task completion, using `evals/golden.jsonl` with `evals/run_eval.py`. At the time this meant 12 end-to-end tasks graded on backend actions and the reply text, not the route. Tags give per-agent slices, such as returns t04-t06 and claims t10.

The baseline was measured on `KIT_MODEL=claude-opus-5` at 12 tasks x 2 reps. It covered tasks complete, latency per task, tokens per task, model calls per task, and how far the score moved between reps. The eval has since grown to nineteen tasks, which were not part of this run beyond the first twelve.